After a user approves a skill from a Model Context Protocol (MCP) server, the server might swap, add or drop a file. Neither route lets that change through under a saved approval. While the host acts on the skill, altered content fails digest verification on read. If the host fetches a new entry through `skills/get` or `skills/list` and any `uri` or `digest` in `resources` differs from the approved set, the approval is void and the user must be asked again before anything loads or executes. The host thus need not poll. SEP-2640, the MCP Skills Extension (Final, created 2026-04-23), mandates this as content-bound approval.